A small academic journal converts submissions by hand: an editor turns Word manuscripts into LaTeX, resizes figures and merges the proofs. Its developer wants an agent to do the whole chain. The cloud sandboxes of Claude Managed Agents (beta), Linux containers used by `cloud` environments, carry a pre-installed tool for each step:

- `pandoc` converts documents, and headless LibreOffice converts office files.
- ImageMagick (`convert`, `identify`) handles figures.
- TeX Live (`pdflatex`, `xelatex`, `latexmk`) typesets the article.
- Poppler utilities (`pdftotext`, `pdftoppm`) and `qpdf` process the PDFs.
- `ffmpeg` deals with supplementary audio and video.
- `tesseract` performs optical character recognition (OCR) on scanned pages.

One limit affects the journal's German and Portuguese scans: `tesseract` comes with English language data.